**I want scraping inside the Python app I already run. I assume the Apify plugin makes me convert the whole app into an Actor first?**

That assumption mixes up two skills. Converting a project into an Actor, Apify's term for a serverless cloud program, is the job of `apify-actorization`. Your case matches `apify-sdk-integration`, another skill in the Apify plugin for Claude. It integrates Apify into an existing JavaScript/TypeScript or Python application using the `apify-client` package. The listing says to use it when adding web scraping, automation or data extraction capabilities to an existing application, which describes what you want to do with your Python app.